Marisa runs a small architecture practice and keeps copying text into Claude by hand: notes from an online workspace one minute, paragraphs from drawings' spec files on her laptop the next. She wonders whether Claude can reach these tools directly, and whether there is one method for all of them.

There are two methods. Claude connects to tools either through the web, using remote connectors, or through the Claude Desktop app, using desktop extensions. The location of the tool decides which one applies. Marisa's online workspace is a cloud service she signs into, so it calls for a remote connector, which works on all Claude surfaces. The spec files live on her own computer, so they call for a desktop extension, which runs locally and is available only in Claude Desktop and Claude Code, not on web or mobile.